Palo Alto Networks is a North America-based company that Anthropic's Claude Platform customer case study describes as the world's largest cybersecurity company. According to that case study, it uses Claude on Google Cloud to raise developer productivity throughout its global engineering organization while keeping its stringent security standards in place. The case study lists the industry as cybersecurity, the company size as large and the partner as Google.